**Does the platform change which Claude models read each other's thinking?**

It does not. Teams that run Claude through the Claude API, Amazon Bedrock or Microsoft Foundry sometimes assume that each platform needs its own table of model pairs for preserved thinking, the practice of replaying earlier `thinking` blocks in later requests. One table is enough. If a model reads another model's blocks, it reads them on every platform that offers both models.

The mechanism starts with the block itself. Each `thinking` block has a `signature`, and the signature names the producing model along with two other things, the conversation record and the previous thinking block. When the block comes back in a request, the API begins with the model check. It compares the model now reading the block against the recorded producer and asks whether the reader is that same model or belongs to a fixed set of other models that read its blocks.

Consider three harnesses. The first sends easy turns to a cheaper model. The second falls back to another model when its primary is unavailable. The third upgrades a conversation from the model it began on. Each one puts more than one model into a single conversation, so each meets the model check, and each meets it the same way on all platforms. Claude Fable 5.1, for instance, reads thinking produced by Claude Opus 5 and Claude Fable 5, and that holds wherever both models of the pair are offered.

Two conditions limit the claim. The platform must offer both models, and the account rules of preserved thinking continue to apply. The full list of readable pairs is on the Preserved thinking page, under "Which model switches keep the reasoning on the Claude API".